**Q: We haven't launched yet, but I'd like to know whether a planned practice fits our privacy policy. What does policy-monitor's direct query check, and what do I get back?**

Direct query mode in the privacy-legal policy-monitor skill (anthropics/claude-for-legal) is built for that. It tells Claude to load the current policy commitments and the actual policy document, parse the practice you describe, and diff it against the policy on six points: data categories, purposes, third parties, retention, user rights and disclosure.

The output marks items as covered, missing or conflicting. Each gap comes with suggested language, and the answer includes a timing recommendation. You start this mode by passing a description of the practice as the argument to `/privacy-legal:policy-monitor`.